The saas-msa-review skill, in the commercial-legal plugin of Anthropic's claude-for-legal repository, calls AI/ML data rights the #1 emerging negotiation point in SaaS contracts. It tells Claude not to stop at checking whether an AI training clause exists and instead to follow a seven-step decision procedure: (1) explicit grant, (2) implicit grant via policy, (3) anonymization standard, (4) competitive contamination, (5) opt-out scope and durability, (6) output ownership, and (7) downstream regulatory chain.